**What does the Blaxel plugin in the Claude marketplace actually give me?**

Blaxel is a plugin listed in the Claude plugin marketplace, and it supplies agent skills for building and deploying AI workloads on Blaxel. Two skills come with it. The first is `blaxel-sdk`, the Blaxel SDK skill, which is for creating cloud sandboxes and deploying agents. The second is `blaxel-cli`, the Blaxel CLI skill, which is for managing Blaxel resources from the command line. The listing has an "Add to Claude" link for adding the plugin.